Daniel, a support analyst, wants to pipe an ordinary written question into Claude Code from a shell script and read the answer. He copied a command from a colleague that includes `--input-format stream-json`, and he has started wrapping his text in JSON by hand to satisfy it.

None of that wrapping is needed. The `--input-format stream-json` flag tells Claude Code that every message on stdin is one newline-terminated JSON line. For plain text, Daniel should drop the flag, because `claude -p`, the non-interactive mode, reads a plain-text prompt from stdin by default:

```bash
echo "your question" | claude -p
```

Removing the flag is also the fix when plain text piped into a stream-json run triggers `stream-json input carried over 256M characters with no newline`, the error Claude Code prints after more than 268,435,456 characters arrive without a newline.